`--health-host 127.0.0.1` is an option that Claude Code 2.1.334 added to the orchestrator of the self-hosted runner. It applies to the orchestrator's health and metrics pages. The changelog of Anthropic's Claude Code files it under "Self-hosted runner" and writes it with the address included:

```
--health-host 127.0.0.1
```

The option is passed to the orchestrator component of the runner.